Sessions that never start and turns that fail are two outcomes to prevent when redeploying an older release in place of self-hosted Claude Managed Agents 0.20.0. The first happens to any agent with a session advisor, and taking the advisor off the agent avoids it. The second can happen in sessions using async tools, which should run to completion and be archived afterward. The time for these changes is before 0.20.0 is stopped.